Every time Hana deploys her support-ticket classifier, she edits a line of Python to change the address that requests to Claude are sent to: one for the staging proxy, another for production. She has twice shipped the wrong one.

The Anthropic Python SDK calls this address the base URL, and the client takes it as `base_url`. Two releases made it easier to supply. Version 0.5.0, released on 2023-10-18, let `base_url` accept `httpx.URL` instances, which are the URL objects of the httpx HTTP library, so code that already builds addresses that way can pass them directly. Version 0.7.0, released on 2023-11-15, added support for reading the base URL from an environment variable. The second one solves Hana's problem: on 0.7.0 or newer she sets the address in each deployment's environment and leaves the code unchanged.